**Auditing our client setup for the anthropic 0.x to 1.x upgrade. Exactly which HTTP objects that we pass in need to come from a different package?**

The `anthropic` Python SDK 1.x is built on `httpx2`, the API-compatible fork of `httpx`. These objects must be created from `httpx2` when you give them to the SDK:

- `Timeout`
- `Limits`
- transports: `HTTPTransport`, `AsyncHTTPTransport` and `MockTransport`
- whole clients, `Client` or `AsyncClient`, supplied as `http_client=`

Class names match those in `httpx`, so the package is the part that changes:

```python
import httpx2
from anthropic import Anthropic

client = Anthropic(
    timeout=httpx2.Timeout(60.0, connect=5.0),
    http_client=httpx2.Client(),
)
```

Include your tests in the audit, since a `MockTransport` handed to the SDK follows the same rule. Plain numbers such as `timeout=30.0` need no edit.